**Q: I entered "500" as the budget for a Claude Managed Agents deployment, expecting a shared $500 pool. Did I get that right?**

No, on two counts. The amount is in cents, so "500" is $5. And it isn't a pool: a deployment applies that same budget to each session it starts, so every session gets its own $5 cap.

A session budget is a dollar cap on one session's list cost, which the platform meters across tokens, web searches, and session running time. The platform enforces it as a hard stop on spend, and it works with any model that has a list price. When a session reaches the cap, or goes a fraction past it, it pauses with `stop_reason: budget_reached`. For an overall backstop, use a workspace spend limit.